Client-side fallback is a retry that the SDK performs on another model after a safety classifier refuses a Claude stream. Its counterpart on Claude Platform, server-side fallback, carries out the retry inside the API. Either one lets an app obtain an answer from a second model instead of ending on the refusal. Claude Haiku 5.5 is an exception on both counts: it lacks server-side fallback, and client-side fallback retries just some of the refusals that occur in its streams.